A team behind a home-renovation advice app wants live lookups with three controls: a ceiling on the number of searches, results from chosen sites only, and answers suited to the homeowner's area. They have been writing all three wishes into the prompt.

In the Messages API, these controls are fields of Claude's web search tool definition. The definition has a versioned `type`, such as `web_search_20250305`, and `"name": "web_search"`. Four optional parameters can follow. `max_uses` limits searches, `allowed_domains` includes results only from the listed domains, `blocked_domains` never includes results from the listed domains, and `user_location` localizes results. A request uses one of the two domain lists, not both.

```json
{
  "type": "web_search_20250305",
  "name": "web_search",
  "max_uses": 5,
  "allowed_domains": ["example.com", "trusteddomain.org"],
  "user_location": {"type": "approximate", "country": "US"}
}
```